**Q: The Juicebox plugin for Claude is just a couple of candidate lookup tools, correct?**

No, the Juicebox listing in the Claude marketplace names 12 tools:

- `create_agent`
- `get_agent_schema`
- `get_candidate_details`
- `get_data`
- `get_project`
- `get_schema`
- `manage_agent`
- `ping`
- `resolve`
- `search_shortlist`
- `start_sourcing`
- `whoami`

The set includes `get_candidate_details` and `search_shortlist`, but it also contains `create_agent`, `manage_agent` and `start_sourcing`. The listing describes the plugin as doing more than lookup: it says the Juicebox plugin lets users launch sourcing agents as well as get candidate and usage insights from Juicebox in Claude.